Five Premium seats on Claude Team at $100 per seat per month, billed annually, come to $6,000 for a year. Adding a one-time $1,000 credit gives $7,000, the maximum in Claude products and credits that Anthropic said on October 6, 2026 a member of its Claude Startups program can get. What a company actually receives in value varies with how many seats it has and of what type, and Anthropic's Supplemental Credit Terms apply to the credits.